**Polling `content_scan` on a plugin version**

This Claude Enterprise Plugins API endpoint returns a version together with its content scan result:

```
GET /v1/organizations/plugins/{plugin_id}/versions/{version}
```

When `content_scan` is not `null`, request the version again every 30 seconds until `content_scan.status` leaves `processing`. Most scans finish in about 1–2 minutes. The API imposes no time limit, so the caller should set one, for example 15 minutes, and stop polling when it passes.